# Questions and Answers on the Report from LSEG's `/research-equity`

These questions concern `/research-equity`, a command in the partner-built LSEG Financial Analytics Plugin in Anthropic's `anthropics/financial-services` repository.

**What arguments does the command suggest?**
Its argument hint is `<ticker e.g. AAPL> [period e.g. FY2024-FY2026]`, meaning a ticker followed by an optional period.

**What does the finished output look like?**
Claude is instructed to present a structured research note. The note opens with an investment thesis summary of 1-2 sentences, and detailed supporting sections with tables come after it.

**Which components does the report contain?**
The synthesis step lists six: a consensus estimates table, a historical financials summary, valuation metrics, price performance, the macro backdrop and an investment thesis summary. The thesis is named last in that list, although the output format places it first in the note.

**How is forward P/E calculated?**
The forward price-to-earnings ratio is the price divided by consensus EPS, where EPS is earnings per share. It is the one formula that the command gives for the valuation metrics.

**Where does the macro backdrop come from?**
In the step just before synthesis, Claude calls `qa_macroeconomic` for GDP, CPI (the consumer price index) and the policy rate. The figures are for the company's primary market. The summary states whether the economic environment acts as a tailwind or a headwind for the sector.

**Where is the guidance on interpreting estimates?**
The command refers to the plugin's **equity-research** skill for domain knowledge on fundamental analysis and estimate interpretation.